**Q: Our requests carry `billing_policy`. If I send the same body to count tokens, does that organization get charged, and do I need a user profile?**

No on both points. In the Claude API, the optional `billing_policy` parameter declares which organization is billed when a request body is sent to `/v1/messages`. The beta `POST /v1/messages/count_tokens` endpoint accepts the parameter for one reason: so that you can count the tokens of the exact body that you will later send. Beyond accepting it, the endpoint ignores it.

Counting tokens bills nobody, so no user profile is required for the call. You can leave `billing_policy` in the body for the count, and it takes effect once that body goes to `/v1/messages`.